A mistyped project tag key can explain a Claude Platform report that returns nothing, or one that returns everything. When the Usage and Cost Analytics API (beta header `analytics-usage-cost-2026-08-24`) gets a filter on a key that the organization never created, a value matches no usage, while an empty entry matches all of it. The empty entry is the way to ask for usage with no value for a tag. In a URL it is `tags[claude_project][cost_code][]=`, and with the SDK or `ant` CLI it is an empty string:

```json
{"claude_project": {"cost_code": [""]}}
```